**Q: During bar prep, the claude-for-legal law-student plugin keeps steering me back to the subjects I'm worst at. I'm guessing that's deliberate and comes from my profile?**

Your guess is right. Bar prep in Anthropic's law-student plugin targets the weak subjects recorded in your profile, and the plugin's README says plainly, "It will keep coming back to them." The profile is stored here:

```
~/.claude/plugins/config/claude-for-legal/law-student/CLAUDE.md
```

Repeated questions on a weak subject are therefore expected behavior. The profile can be changed if it needs updating: you can edit the file directly, re-run setup, or tell a skill to record a new position.